When Claude reads an article from a URL, two things happen to data. The application receives the page content inside the API response, and the site's publisher might keep information about the request, including metadata and the URL that was fetched. Each publisher's own policy governs that retention. This holds for the web fetch tool even though it is eligible for zero data retention (ZDR), a status restricted for Covered Models and, by default, not extended to Legacy ZDR or EFS ZDR for `web_fetch_20260209` and later.